A materials scientist has raised every limit available for running Claude's analysis code on her laptop, and it still isn't enough. She drafts an email to Anthropic describing what she needs, and considers pasting in her latest draft findings and her cluster login to illustrate the job.

The address for Claude Science feedback, including requests for more compute, is claude-science-feedback@anthropic.com. Anthropic uses Claude to summarize what is emailed there and shares the feedback within Anthropic. Anthropic may also use it to improve its products and safety models.

Passwords, keys, patient data, and unpublished results should not be sent to that address. She removes the login and the draft findings, and describes only the memory, processor cores, and job length her work requires.